**Q: What kinds of things does Claude's Zoom plugin expect people to build with Zoom Team Chat?**

The Zoom plugin is a partner-built Claude plugin in Anthropic's knowledge-work-plugins repository on GitHub, and its Team Chat reference skill is called `build-zoom-team-chat-app`. That skill sorts common Zoom Team Chat use cases into four categories: notifications, workflows, integrations and automation. Each category comes with four examples. CI/CD build notifications fall under notifications, approval requests fall under workflows, LLM-powered assistants fall under integrations, and scheduled messages fall under automation. The skill describes itself as background reference, meant for use once the workflow is clear, especially when the difference between the Team Chat API and the Chatbot API matters.